A freelance developer built a tutoring site where teachers present their slides, but pressing the share button produced either an error or an empty box. In the Zoom Video SDK for web, `startShareScreen()` fails or displays nothing when it receives the wrong kind of element, according to the Zoom plugin's troubleshooting guide. Sometimes it needs a video element and sometimes a canvas.

The stream can say which. Call `stream.isStartShareScreenWithVideoElement()` first. A true result means passing a video element, which TypeScript code casts with `video as unknown as HTMLCanvasElement`; a false result means passing a canvas.

```javascript
if (stream.isStartShareScreenWithVideoElement()) {
  const video = document.getElementById('share-video');
  await stream.startShareScreen(video as unknown as HTMLCanvasElement);
} else {
  const canvas = document.getElementById('share-canvas');
  await stream.startShareScreen(canvas);
}
```